**Q: I'm new to Claude plugins and planning a trip. Is there anything I can add to Claude that helps with finding flights?**

Yes. GoVola is a plugin listed in the Claude marketplace on claude.com, and its page has an "Add to Claude" option. Its purpose is searching for flight offers. According to GoVola's listing, you can search routes and prices and compare them across airlines. The listing also says the plugin surfaces alternatives, including multi-airline combos, meaning itineraries that combine flights from more than one carrier. The stated aim is to let you pick the option that best fits your time and your budget. In GoVola's own words, it "helps you find flight offers without the usual hassle."